"Best-effort" is the term for how Claude's Message Batches API provides prompt cache hits, and it means that a hit is not guaranteed for any given request. The cause lies in how batches run: their requests are processed asynchronously and concurrently. Prompt caching is supported in batches, but the reduction in cost and processing time that it offers is a potential gain and not a fixed one.